**Q: Some of our staff sign in with Google SSO just fine, but Claude acts like they have no seat. How does Claude decide which seat a login belongs to?**

Claude matches a single sign-on (SSO) login to a provisioned seat by email address, which is its primary identifier, and the two values must be an exact string match. In Google Workspace, the seat is created by SCIM auto-provisioning and the login is handled by SAML SSO. These can send different email values, especially for people who have email aliases. When the strings differ, Claude cannot connect the login to the seat, and access is blocked. This scenario applies to Enterprise plans and Console organizations that use SCIM provisioning.